A team building a property-management agent wrote one error handler for everything. It assumes background work survives any failure, so it leaves maintenance approvals open for landlords. Occasionally a landlord clicks approve and nothing happens.

Claude Managed Agents (beta) with async tools separates two cases. The agent makes calls through scripts, and after most stops, such as a refusal or a `billing_error`, those scripts stay open. Some errors aren't stops, though: at those, the server ends the thread's scripts and closes their calls. Examples include a safety check by Anthropic that ends the turn, and an error with exhausted retries because the thread isn't allowed to run or use its model.

A closed call gets a result with `is_error` set to `true`. For a custom tool, the event is `user.custom_tool_result`. The handler should watch for these results and retire the matching approval, since answering a closed call doesn't affect it.